**Q: My users type fast. If a background summary of their Claude conversation is still running when the next turn qualifies for another one, won't I end up with threads piling up?**

The Claude Cookbook's `InstantCompactingChatSession` (Python Anthropic SDK) prevents that by allowing one background memory update at a time:

```python
def _trigger_background_update(self):
    if self._update_thread is not None and self._update_thread.is_alive():
        return
    messages_snapshot = self.messages.copy()
    snapshot_index = len(messages_snapshot)
    current_tokens = self.current_context_window_tokens
    self._update_thread = threading.Thread(
        target=self._background_memory_update,
        args=(messages_snapshot, snapshot_index, current_tokens),
        daemon=True,
    )
    self._update_thread.start()
```

If the previous thread is alive, the method returns without starting another. Otherwise it copies the message list, records the copy's length and the current token count, and hands all three to `_background_memory_update`, the method that builds the summary. Setting `daemon=True` keeps background work from preventing program exit.